**A slow login server on Monday mornings**

Hotel staff report that connecting their housekeeping tool to Claude fails after quiet weekends. The operations developer, Amara, finds that her authorization server sleeps when idle and needs about 15 seconds to answer its first request. The tool is a remote MCP server that uses OAuth 2.0.

Claude's OAuth client sets time limits on these calls:

| Request | Time allowed |
| - | - |
| Discovery endpoint | 10 seconds |
| Registration endpoint | 10 seconds |
| Token endpoint | 10 seconds |
| Refresh requests | 30 seconds |

A 15-second wake-up exceeds the 10 seconds that discovery, registration and token endpoints get, although it would fit within the 30 seconds allowed for a refresh request. Amara has to bring those three endpoints under 10 seconds. The limits apply in claude.ai, Claude Desktop, Claude mobile, Claude Code and Cowork.